**Reading Zoom Phone common areas**

An app that needs to enumerate Zoom Phone common areas and also fetch the details of a single one can cover both calls with one granular OAuth scope. Per the granular scopes reference in the partner-built Zoom plugin (anthropics/knowledge-work-plugins), the endpoints "List common areas" and "Get common area details" are each mapped to `phone:read:common_area:admin` or its counterpart `phone:read:common_area:master`.